**How long does a prompt have to be before Claude Sonnet 5.5 will cache it? My system prompt is fairly short, maybe 300 tokens.**

For prompt caching on Claude Sonnet 5.5, the minimum cacheable prompt length is 512 tokens. A 300-token prompt on its own falls below that floor, so it is too short to cache. A prompt of 512 tokens or more meets the length requirement.

The threshold is counted in tokens, not words or characters, so compare it against a token count. Once a prompt qualifies, reading it from the cache on Claude Sonnet 5.5 costs $0.10 per million tokens, against $2 for regular input. The 512 figure here is the one stated for Claude Sonnet 5.5.